Lukas writes technical books and keeps his drafts in `~/Manuscripts`. Now and then a script that Claude Code runs in its sandbox has good reason to use that folder, but he wants to decide each time. His workaround has been to add a blocking rule and delete it again as needed.

Claude Code v2.1.354 or later offers `sandbox.filesystem.ask`, a list of paths that need the user's approval before sandboxed commands use them. It is unset by default and can go in any settings file: user, project, local or managed.

```json
{
  "sandbox": {
    "filesystem": {
      "ask": ["~/Manuscripts"]
    }
  }
}
```

The prompt doesn't interrupt the command. The command is blocked, and if its error names the path, Lukas sees a permission prompt once Claude has finished responding.